A rendered image that shows someone resembling the user, but looks like a new AI picture, signals that the prompt asked `nano-banana-2` to compose a frame instead of editing the original. The correct result looks like the user's own selfie with a small tweak. Telling these two outcomes apart is the verification step that the QuickDesign skill's file `avatar-edit-not-regenerate.md` asks Claude to perform on each rendered UGC (user-generated content) edit.